**Is it only older CAs that can linger on an MCP tunnel proxy?**

*New to Claude Enterprise tunnels. I understand adding a previous CA to the check's list, but can a newer one belong there too?*

A newer one can. Suppose you started moving to a new certificate authority (CA) and then went back to the old one. A proxy might still serve a certificate from the new CA, and that includes a proxy on an added host. Whenever that might be true, put the new CA's fingerprint on the list of expected CAs, next to the fingerprints printed from each install. An Owner helps you with this part of the check and afterward compares the list with **Certificates** on the tunnel's page.